**Finding an older Cowork task**

An older Claude Cowork task carries over when an account moves to the experience where Cowork and chat are one. To locate it, look for its name in Recents; users with the new look can find it in Library. Older tasks currently fall outside what search includes, since search reaches only chats and new conversations. This applies to Pro, Max, and Ultra accounts reached by the staged rollout, and to Team and Enterprise plans with Chat and Cowork unified on.